**A configured Claude Code hook never executes**

If you added a hook to Claude Code and nothing happens when it should fire, start from where the hook is defined. For one that comes from managed settings, the thing to verify is that the policy is actually in force. For other hooks, make sure that Claude Code shows the hook and lists it beneath the event you intended. The command that displays this list is `/hooks`, entered at the Claude Code prompt.